# mcpdod, the mcpdo connection daemon

`mcpdod` is the background daemon behind mcpdo, a tool in the MCP Inspector (v2). mcpdo hands its connections to Model Context Protocol servers over to this daemon so that they stay open from one command to the next. You never launch `mcpdod` yourself. It starts automatically the first time a command needs it, which means either `mcpdo connect` or any command that runs against a connection. No separate "start the daemon" step exists for you to opt into.